Removing a skill from Claude Platform is done through the Skills API, the eight endpoints that manage skills and their versions. The request uses the `DELETE` method, and the path ends with the ID of the skill to remove:

```
DELETE /v1/skills/{id}
```

That call is named Delete Skill. It is one of two `DELETE` endpoints in the Skills API, and it targets the skill itself, whereas Delete Version targets a single version.